A fund administrator reviewing a colleague's account schedule asks where the first and last numbers are supposed to come from. The opening figure looks as if it was copied from an old spreadsheet, and he wants a firmer basis.

The roll-forward skill of the month-end-closer plugin in Anthropic's anthropics/financial-services repository names the acceptable support for both ends of a roll-forward, the schedule that connects an account's beginning balance to its ending balance. The beginning balance has two possible ties: the prior-period close package, or the general ledger (GL) balance at the prior-period end date. The ending balance has one: the GL balance at the period-end date. For a March schedule, the opening number therefore ties to February's close package or to the GL balance at the end of February, and the closing number ties to the GL balance at the end of March.